**Example configuration for `anthropic_beta_rbac_group_member`**

The documented example for `anthropic_beta_rbac_group_member`, a resource of the public-beta Anthropic Terraform provider, fills its two arguments in different ways. For `rbac_group_id`, which identifies the RBAC (role-based access control) Group, it references the `id` of an `anthropic_beta_rbac_group` resource. For `user_id`, it gives a sample literal user ID string that begins with `user_`.

```terraform
resource "anthropic_beta_rbac_group_member" "example_beta_rbac_group_member" {
  rbac_group_id = anthropic_beta_rbac_group.example_beta_rbac_group.id
  user_id       = "user_01WxYzAbCdEfGhJkMnPqRsTu"
}
```